To pin down a brand's personality, the Brand Voice plugin (Tribe AI, for Claude Cowork) uses attributes in pairs: one side states what the brand is, and the other side states a boundary it should never cross. These pairs are collected in the "We Are / We Are Not" table, which the plugin's brand-voice-enforcement skill treats as the anchor of brand voice.